**Is my deployment's GitHub token saved in state like everything else?**

*I've used Terraform for years, and my rule of thumb is that any argument you set lands in state. Before I hand the Anthropic provider a repo token and some vault secrets, is that true here?*

These two are exceptions. In the Anthropic Terraform provider (in beta), vault credential secrets and a deployment's GitHub repository token are write-only arguments. Write-only means that Terraform sends the value to the API but never keeps it in state or in plans. Your rule of thumb still fits other Managed Agents values: agent system prompts, custom tool schemas, memory content, and skill files written as `content` are all stored in state in plain text.